**The compact feature of the Claude Agent SDK**

The compact feature of the Claude Agent SDK automatically summarizes previous messages when the context limit approaches, so that the agent won't run out of context. Anthropic describes it under the heading "Compaction" in its September 29, 2025 article, noting that context maintenance becomes critical when agents run for long periods of time. The feature is built on Claude Code's compact slash command.